When tool spans from a Claude Managed Agents self-hosted sandbox are missing from your tracing backend, check two things. Can the sandbox connect to that backend? Is an OpenTelemetry tracer provider registered in the process where the worker runs? The location of the registration matters because the spans are emitted in that process by `EnvironmentWorker`, the environment worker in the Python, TypeScript and Go SDKs, once both requirements are met.